During one planning run, Kofi's event-production agent attempted several file writes: a short note, a brief checklist and the venue plan itself. His code took the first captured string and showed the client the note.

The Claude Cookbook chief of staff notebook (September 2025) solves this for plan mode in the Claude Agent SDK for Python with `extract_plan_from_write_tool`. The helper loops over content strings captured from Write tool calls and returns the first one that either holds a valid `<plan>` block (longer than 200 characters by default) or exceeds the fallback length of 500 characters. Both tests run per string, so a long untagged string wins over a tagged one that comes later.

```python
import re

def extract_plan_from_xml(text, min_length=200):
    if not text:
        return None
    match = re.search(r"<plan>(.*?)</plan>", text, re.DOTALL)
    if match:
        extracted = match.group(1).strip()
        if len(extracted) > min_length:
            return extracted
    return None

def extract_plan_from_write_tool(write_contents, min_fallback_length=500):
    for content in write_contents:
        plan = extract_plan_from_xml(content)
        if plan:
            return plan, "Write tool capture"
        if content and len(content.strip()) > min_fallback_length:
            return content.strip(), "Write tool capture (no XML tags)"
    return None, None
```